**Total newcomer here. People say "top-level classifier" and "sub-classifier" about Claude support ticket routing. Who decides what?**

The top-level classifier makes the coarse decision, and a sub-classifier makes the fine one. In Anthropic's two-level example, the top level sorts every ticket into "Technical Issues," "Billing Questions" or "General Inquiries." The ticket then goes to the sub-classifier belonging to the chosen category, which refines the label.

Three paths through that tree show the idea. A customer who can't get online lands in Technical Issues and then Network Connectivity. Someone wanting their money back goes to Billing Questions and then Refund Requests. A person asking where a shipment is ends up under General Inquiries and then Order Status. Using several classifiers can add latency, so Anthropic recommends Haiku, the fastest model, for the hierarchy.